The Control your Mac plugin on the Claude marketplace lists exactly one tool, and that tool is named `osascript`. Through it, the plugin executes AppleScript commands to automate tasks on macOS systems. No other tools appear under the plugin's Tools heading, so `osascript` is the single tool that Control your Mac gives to Claude.